**Q: With `view=basic`, a memory's `content` comes back as `null`. Do the size and hash still come through so I can tell whether it changed?**

They do. For an `anthropic_beta_bedrock_memory`, the Anthropic Terraform provider's resource for a text document in a memory store, `content` is `null` when the response uses `view=basic`, but two read-only attributes are always set regardless of `view`.

One is `content_size_bytes`, a number giving the size of the content in UTF-8 bytes. The other is `content_sha256`, the 64-character lowercase hex SHA-256 digest of those bytes. Because both are always populated, you can detect changes to a memory without fetching its content.